Thirteen factors apply before the TTAB and Federal Circuit, and eight apply in each of the Second and Ninth Circuits, when trademark confusion is analyzed. The two eight-factor tests come from *AMF Inc. v. Sleekcraft Boats*, 599 F.2d 341 (9th Cir. 1979), and *Polaroid Corp. v. Polarad Electronics Corp.*, 287 F.2d 492 (2d Cir. 1961). The thirteen-factor test comes from *In re E. I. du Pont de Nemours & Co.*, 476 F.2d 1357 (C.C.P.A. 1973). These counts and citations are the ones listed in the `/ip-legal:clearance` skill of Anthropic's claude-for-legal repository.